**Q: I keep seeing MCP extensions labeled "Stable." Does that mean they're part of the core protocol now?**

No. SEP-3392 (Extension Lifecycle), a Final Process SEP for the Model Context Protocol created on 2026-09-25, defines a Stable extension as a released, maintained part of the MCP ecosystem that lives outside the core specification. Stable is the third maturity stage, after Experimental and Beta, and its specification sits under `specification/stable/<name>` in the extension's repository.

An extension leaves the Stable stage in one of two ways. It can be promoted to Core, meaning the feature joins the core protocol through a Standards Track SEP, or it can be deprecated. Being Stable does not turn an extension on: extensions at every stage stay disabled by default and need explicit opt-in.